Optional `RepResult` fields in hillclimb state schema v2 (claude-api skill) include five that describe how one repetition of an eval example went:

```ts
explanation?: { [metric_id]: string },
model?:       string,
perf?:        { [perf_field_id]: number },
attachment?:  string,
transcript?:  Turn[],
```

`explanation` gives the judge's rationale per metric. `model` is the id of the model that produced the rep, taken from the response. `perf` holds numeric runtime values keyed by perf field id. `attachment` is a relative path to a per-rep output screenshot, and `transcript` is the list of `Turn` objects.